**Adaptive thinking and zero data retention**

Adaptive thinking, the Claude Platform feature in which Claude determines per request whether to think and for how long, is eligible for zero data retention (ZDR). The eligibility carries a condition: restrictions apply to Covered Models. Its ZDR status is therefore "Eligible" with that qualification, and the applicable endpoint is `/v1/messages`.